The setting that cost 2.9 times more also scored lower in Anthropic's November 3, 2026 DeepResearch Bench II runs. At $4.86 USD per task, it fell 1.9 points short of Claude Opus 5.5 at `medium` effort ($1.68 USD) over 44 fully graded research tasks, with a 95% interval of -3.6 to -0.2. Later runs that kept the same truncation of long search queries put the shortfall at 0.9 points on 43 tasks, and that interval (1.0 above to 2.7 below) spans zero. The trailing setting was pre-release Claude Fable 5.2 at `high`.